A grant writer has last year's application, the funder's guidelines, and a dozen photos of handwritten notes. She has been retyping pieces of them into her Google Docs draft so that an assistant can see everything together.

Retyping isn't necessary with Claude for Google Workspace, the beta Claude sidebar for Google Docs, Sheets, and Slides (Pro, Max, Ultra, Team, and Enterprise plans). She can attach reference files to a message, and Claude reads them alongside the file she has open. Three limits apply: up to 20 files per message, 30 MB per document, and 10 MB per image. Her two documents and twelve photos make 14 attachments, which fit in one message as long as each document is within 30 MB and each photo is within 10 MB.